Price predictability comes with a maintenance duty when the Claude API retries refusals on other models. A developer who must say, before any request runs, which model rates could end up on the bill can get that answer by naming the fallback models explicitly. From then on, the developer is responsible for updating those names. In server-side fallback (beta), this is done by giving the `fallbacks` field a list of models.